The key-outage error codes of the Plugins API for Claude Enterprise are `cmek_key_disabled` and `cmek_key_network_blocked`, both sent with status `400`. They indicate that the organization's customer-managed encryption key is unavailable. One of them comes back on four kinds of request during the outage:

- downloading a version's archive
- creating a plugin
- creating a version of a plugin
- changing the served version, meaning the version that members are served

A `503` is also possible on any of these requests.